Cleaning up request headers in a Claude API integration raises the question of whether sandboxed code needs a beta flag. It does not: code execution is a stable feature, and none of its three current versions (`code_execution_20250825`, `code_execution_20260120`, `code_execution_20260521`) calls for one. The header in question is `anthropic-beta`. Legacy code execution beta headers continue to be valid opt-ins, so an integration that already sends them can keep doing so.